**What's an "AI teammate" in Asana, and does it remember anything between requests?**

"AI teammates" is Asana's name for its AI agents, and they do retain information. Anthropic's September 2026 article on Asana describes shared memory as one of their key features. Shared memory lets an agent hold on to information from earlier instructions, and multiple users can reuse that memory to get tasks or jobs done faster. Arnab Bose, Asana's Chief Product Officer, compared it to developing a colleague: "AI teammates can be coached and trained as if they were a person on your team."